# Quick reference: where each MCP tunnel install keeps its CA certificate

This card covers Claude Enterprise MCP tunnel installs on release 3.0.0 or later. A fingerprint of the certificate authority (CA) certificate tells you which CA under **Certificates** on the tunnel's page belongs to an install. Read the table from the top, because the first row takes priority over the deployment type.

| Install | Certificate to read | Where to run |
|---|---|---|
| Your own server certificate, on any deployment | `ca.crt` of the CA that signed the deployed `tls.crt` | The directory that holds that `ca.crt` |
| Helm, without your own server certificate | `ca.crt`, base64-encoded in the `mcp-tunnel` secret | Against the cluster with `kubectl` |
| Docker Compose, without your own server certificate | `data/ca.crt` | The deployment directory, on the first host if you added hosts |

**Your own server certificate.** The signer of the deployed `tls.crt` might not be the newest CA you have, so confirm which one signed it.

```bash
openssl x509 -in ca.crt -noout -fingerprint -sha256 | cut -d= -f2 | tr -d : | tr A-F a-f
```

**Helm.** An install with another install name uses that name in place of `mcp-tunnel`.

```bash
kubectl -n mcp-tunnel get secret mcp-tunnel -o jsonpath='{.data.ca\.crt}' | base64 -d |
  openssl x509 -noout -fingerprint -sha256 | cut -d= -f2 | tr -d : | tr A-F a-f
```

**Docker Compose.**

```bash
sudo cat data/ca.crt | openssl x509 -noout -fingerprint -sha256 | cut -d= -f2 | tr -d : | tr A-F a-f
```

A Helm install that serves your own certificate therefore uses the first command and skips the second.